One breakpoint that stays on the system prompt and another that follows the newest message can coexist in a request to Claude Opus 5.6:

```json
{
  "model": "claude-opus-5-6",
  "max_tokens": 1024,
  "cache_control": { "type": "ephemeral" },
  "system": [
    {
      "type": "text",
      "text": "You are a helpful assistant.",
      "cache_control": { "type": "ephemeral" }
    }
  ],
  "messages": [{ "role": "user", "content": "What are the key terms?" }]
}
```

The marker inside the `system` text block is the stationary one, an explicit cache breakpoint. The field beside `max_tokens` produces the moving one through automatic caching, which Amazon Bedrock (`bedrock-runtime`) does not support. Together they occupy two of the request's 4 breakpoint slots.